**Questions about connector names in Claude Enterprise analytics**

*Which call reports connector usage, and who can make it?*
The Claude API's Get Connector Usage endpoint, `GET /v1/organizations/analytics/connectors`, returns per-connector metrics for a given day with cursor-based pagination. The organization must be on a Claude Enterprise plan, and the API key must have the `read:analytics` scope.

*Why does the response say "atlassian" when our connector is called "Atlassian MCP server"?*
Names come from various sources and are normalized. Both "Atlassian MCP server" and "mcp-atlassian" appear under "atlassian".

*Do I have to know the normalized name to filter on a connector?*
A display name can be used. For example, 'GitHub MCP' matches its normalized stored form, 'github'. Matching is also case-insensitive, so capitalization does not matter:

```
GET /v1/organizations/analytics/connectors?date=2026-04-02&filter[]=connector_name:GitHub
```

*Some rows show an id in place of a name. Can I still find them by name?*
Yes. When a row's `connector_name` is an opaque connector id, the `connector_name` filter also matches the connector's display name, the value in `connector_display_name`.

*In what order do the connectors come back?*
They are sorted by connector name in ascending order by default. The `order` parameter takes `asc` or `desc` and applies to the field named in `order_by`, or to the default sort field when `order_by` is omitted. If `order_by` names a metric such as `distinct_user_count`, the default direction becomes `desc` and the response is a top-N ranking. Sending `order` without `order_by` returns 400 if the request also has `group_by[]` or a filter on `product`, `rbac_group_id` or `user_id`.